# Questions and answers: refusing and denying in Claude Code policy mods

A policy mod is an organization's own Claude Code mod, a plugin that runs code inside Claude Code, written to watch or refuse what other mods do.

**What is the difference between `{ refuse }` and `{ deny }`?**
`{ refuse }` comes from a `plugin.register` hook and acts at load time. `{ deny: 'your reason' }` comes from a hook named after a mods API call and blocks that call without refusing the whole mod. Check who made the call before denying it.

**Which calls can a policy mod hook?**
Most mods API calls, by name, to record or refuse them. Hooking `fs.write` delivers other mods' `$.fs.write` calls.

**How much does `{ refuse }` keep out?**
On Claude Code v2.1.326 or later, the whole plugin, its MCP servers and the hooks in its `hooks/hooks.json` included. Earlier versions left out only the hooks module. To stop only the mod on both, put this line before the refusal:

```javascript
if (e.provides) return next({ ...e, provides: { ...e.provides, modules: [] } })
```

**How does the hook tell a user's mod from the organization's?**
By `e.tier` on the `plugin.register` event, which is `prepend`, `user`, `append`, or `builtin`. Every mod that a person installs has the tier `user`.

**Why does a check for `'$.process.run'` never match?**
`e.uses.calls` writes each method as `namespace.method`, such as `process.run`. The `$.` prefix belongs to the output of `claude plugin validate` and isn't in the array.

**Should a policy mod simply refuse every `user` mod?**
No custom mod is needed for that. Set the built-in guard's `allowManagedModsOnly` option in managed settings. A policy mod serves the cases that option can't: allowing some users' mods while refusing others, or recording what mods do.